Who ends up reading the content of a generated results page? In an eval hillclimb on a Claude app, where changes are proposed and scored in rounds, it is the same session that proposes those changes, at the moment it opens the page for checking. That session reads no transcripts and must not see held-out test content, which is why a script builds any page beyond `report.html`. Anything embedded still reaches the session, so the script is no shield.